**What are all the ways a control ends up `failed` in Security posture? I'm reading results through the Compliance API.**

There are two general causes and one special case. A control is `failed` when it does not meet its recommended value. It is also `failed` when a person has attested it as Failed (`control_failed`), a recorded statement that the control is not in place.

The special case belongs to the response of the current-results endpoint. An automatic control, one whose current value is checked against the recommended value, comes back as `failed` when its check fails, even if someone attested it as Completed (`completed`). Keep the two identifiers apart in your code: `control_failed` is an attestation value, and `failed` is a result.